Paralegals using a contract-review tool keep asking the same thing after each answer: which clause says that? The developer had been pasting retrieved clauses into the prompt and asking Claude to add bracketed footnote numbers, then matching those numbers back to files by hand.

Claude Platform has a content block built for this job. Search result blocks (`"type": "search_result"`) let Claude cite the developer's own content the same way it cites web search results. They are meant for RAG (Retrieval-Augmented Generation) applications, where answers need to be attributed to the developer's documents. Each citation carries the `source` and `title` values that the developer supplied, so the footnote matching can go. On a supported model such as `claude-opus-5-6`, with citations enabled, each clause is sent like this:

```json
{
  "type": "search_result",
  "source": "kb://contract-88-clause-4",
  "title": "Supplier Agreement, Clause 4",
  "content": [{"type": "text", "text": "Either party may terminate with 60 days' notice."}],
  "citations": {"enabled": true}
}
```